A pass earned on the second try is recorded as a failure by default when hill-climbing a Claude-powered app, and only the app's owner can choose a different policy. That second try also has to be visible in the cost figures, not hidden inside the runner. The scoring half of this is called strict per-attempt scoring, and `/claude-api hillclimb` applies it, together with the cost rule, to any eval runner that retries failed cases.